The `_additionalProperties()` call in the Anthropic Java SDK returns a `Map<String, JsonValue>` holding the undocumented properties of a Claude API response. Each key is a property name, and each value is a `JsonValue`, the SDK's type for a raw JSON value in the `com.anthropic.core` package. In this example, `client` is an `AnthropicClient`, `params` is a `MessageCreateParams`, and `secretProperty` stands in for the name being looked up.

```java
import com.anthropic.core.JsonValue;
import java.util.Map;

Map<String, JsonValue> additionalProperties = client
    .messages()
    .create(params)
    ._additionalProperties();

JsonValue secretPropertyValue = additionalProperties.get("secretProperty");
```